**We accepted the Platform Zero Data Retention terms. Who tells us that access is live so we can move customers over?**

Your platform decides who does the checking, and the check comes before you move any eligible end-customer traffic to zero data retention (ZDR). On Amazon Bedrock, Claude Models on Google Cloud (Google managed), and Microsoft Foundry, your Anthropic account team confirms that access is on. On the Claude API, Claude Platform on AWS, and Claude Models on Google Cloud (Anthropic managed), you verify it yourself in two steps: confirm the retention settings of your workspaces, then send a test request through the workspace for eligible end customers.